**Can I tear down an EFS bucket that shows "Draining"?**

*We moved every workspace off an old bucket that we'd used with Enterprise Frontier Safeguards. The Claude Console now says "Draining". Safe to delete it and revoke Anthropic's permissions?*

No. In customer-owned storage for Enterprise Frontier Safeguards (beta), **Draining** marks a bucket that a workspace used earlier and that none uses at present. You need to keep the bucket, and you need to leave Anthropic's access to it in place. That applies to Amazon S3 and Google Cloud Storage buckets alike.

Don't confuse it with **Deleting**, a separate status. **Deleting** appears while Anthropic is finishing a delete of the storage destination, and you can't use a destination in that state.